**Q: The tunnel already authenticates the connection. Why would I bother adding auth to the MCP servers sitting behind my Claude Platform MCP tunnel?**

The tunnel's authentication works at the transport level, and OAuth on the server adds a second layer. For MCP tunnels on Claude Platform (research preview), the recommendation is to configure every upstream MCP server, meaning each of your servers behind the tunnel, to require OAuth as the MCP authorization spec describes: https://modelcontextprotocol.io/specification/2025-11-25/basic/authorization.

You gain two things. OAuth gives defense in depth on top of the tunnel's transport authentication, and it allows user-level authorization at the data layer.

Keep each server's scope narrow as well. A server should expose only the tools and data that its purpose requires.